A nonprofit's operations head has Claude answering in three chosen Slack channels. One is large and busy, and she wants to narrow who can call on Claude and put a ceiling on that channel's costs.

Claude Tag has a control for each. A per-channel spend limit caps what a channel spends. The restriction toggle decides who can use Claude; an Owner changes it under **Access** on the **Advanced** tab of **Claude's access > Channels > Slack**, and it is off by default.

- **Team plan:** **Restrict to your organization** admits only Slack users with a Claude account in the organization, though it doesn't always require sign-in in Slack Connect channels.
- **Enterprise plan:** **Restrict to roles with Claude Tag access** admits only members whose role grants **Claude Tag in Slack**, which built-in roles always do.

The toggle applies to channels and DMs alike.